**Q: I'm pretty new to Python environments, and I already had the `anthropic` package installed from an older project. How do I set up dependencies for the knowledge-wiki quickstart and know I've got the right version?**

From the `managed-agents/knowledge-wiki` folder of anthropics/claude-quickstarts, install the dependencies:

```bash
pip install -r requirements.txt
```

That file pins the `anthropic` Python SDK at `>=2.0.0,<3`, meaning any version from 2.0.0 up to but not including 3. Since your environment had an older copy, confirm that the upgrade took effect by printing the installed version:

```bash
python3 -c "import anthropic; print(anthropic.__version__)"
```

A printed version below 2.0 means the old package is still in place. In that case, upgrade it directly:

```bash
pip install -U "anthropic>=2.0.0,<3"
```